Keeping a heuristic rubric and memory attached matters to a designer who audits competitors again and again. In Claude Cowork, the way to get that is to create a project from the folder used for teardowns, meaning the folder on the user's machine that Claude reads from and writes the scored results to. The advice applies to people who do teardowns regularly.